A gardening-advice bot sometimes shows "water the roots , then mulch" or a doubled space after recovering from a broken connection. Its maintainer, Keiko, streams replies from the Claude Messages API in Python and always inserts a separator between the old and new text.

The join needs three cases. In this code, `partial` is all the text from before the interruption, `saved` is that text without its last word, `gap` is the space or line break before the removed word, and `rest` is the resumed text:

```python
if not rest:
    reply = partial
elif rest[0].isspace() or rest[0] in ".,;:!?)":
    reply = saved + rest
else:
    reply = saved + gap + rest
```

An empty `rest` keeps the original text whole. A leading space or punctuation mark needs no separator, and anything else gets `gap` back. Keiko redraws the screen from `reply`. The pattern fits languages with spaces between words, and resuming works for text only, on Claude 4.6 and later models.